Forty versus five hundred is the comparison used to argue against a bloated prospect list. Forty rows that were researched, and that the business owner will really pick up the phone for, are held to be worth more than five hundred scraped rows the owner bounces off. The instruction built on that comparison, "Do not pad the list," is given to Claude by grow-pipeline, a skill in Anthropic's small-business plugin.